**What can outrank the federation environment variables?**

*I'm auditing a container image. List everything that would beat our Workload Identity Federation settings when the Anthropic SDK picks a credential.*

Three things can. The SDK walks five tiers and stops at the first source that yields a credential:

1. Constructor arguments
2. `ANTHROPIC_API_KEY` / `ANTHROPIC_AUTH_TOKEN`
3. An explicit `ANTHROPIC_PROFILE`
4. The federation environment variables, such as `ANTHROPIC_FEDERATION_RULE_ID` and `ANTHROPIC_IDENTITY_TOKEN_FILE`
5. The implicit active profile

Federation is fourth, so your audit should cover credentials passed in code, the two key and token variables, and `ANTHROPIC_PROFILE`. Only the implicit active profile ranks below federation. A leftover `ANTHROPIC_API_KEY` deserves particular attention, because it overrides federation silently.